A tenant facing eviction has never been inside a courtroom and is anxious about every envelope that arrives. The law student handling her case at a housing clinic worries that his update will read like a law school memo and confuse her.

Running `/legal-clinic:status client` uses the client mode of the `status` skill, part of the legal-clinic plugin in Anthropic's anthropics/claude-for-legal repository. That mode pictures a reader much like this tenant: probably stressed, and possibly unfamiliar with legal process. The skill directs Claude to write at the reading level given by the plain-language standards in the plugin's configuration file, `~/.claude/plugins/config/claude-for-legal/legal-clinic/CLAUDE.md`. The default is 6th grade, which applies unless those standards set a different level. The letter is still a draft that requires student review and the clinic's supervision step.